**Q: What difference did Claude make to EvenUp's internal engineering projects, in the team's own words?**

Emre Yamangil, EvenUp's Principal Machine Learning Engineer, pointed to work that would otherwise not have been done. His team at the personal injury legal AI company built two internal projects with Claude: an AI cost-and-forecasting system that steers EvenUp's model decisions, and a set of agents that debug other agents. In Anthropic's customer case study on EvenUp, he said of the pair: "Neither project would have ever been staffed on its own. Both exist now." His claim was about staffing: by his account, EvenUp would not have assigned people to either project by itself.